Datadog, Grafana Cloud and Honeycomb each provide a ready-made observability integration for Claude API usage and cost, so no custom code is needed. Datadog offers LLM Observability with automatic tracing and monitoring. Grafana Cloud's integration is agentless and comes with out-of-the-box dashboards and alerts. Honeycomb provides advanced querying and visualization through OpenTelemetry.